**The Product Management plugin and competitive analysis in Claude Cowork**

A competitive teardown is a structured comparison of your product against named rivals. Claude Academy presents one as a Claude Cowork workflow for product teams, titled "Competitive teardown and positioning gaps." The workflow ends with two deliverables: a feature and positioning matrix, and a gap brief. Between them they answer three questions: where you win, where you are exposed, and what the competitors shipped.

The starting point for this work is the Product Management plugin. It supports a product manager's recurring jobs: writing feature specs, planning roadmaps, synthesizing user research, keeping stakeholders updated and staying ahead of the competitive landscape. The plugin ships with skills, which are named with a leading slash. Its market-analysis skills come already structured to build a matrix and score gaps, so a team begins from an existing structure.

Two of the plugin's skills cover different jobs:

| Skill | What it does |
|---|---|
| `/competitive-brief` | Creates a competitive analysis brief for one or more competitors or for a feature area |
| `/roadmap-update` | Updates, creates or reprioritizes a product roadmap |

The scope of `/competitive-brief` is flexible. A product manager can aim it at a single rival, at several rivals, or at one feature area. `/roadmap-update` deals with your own plans, whether that means drafting a first roadmap, revising an existing one or reordering its priorities. For the teardown itself, `/competitive-brief` is the skill that fits.